**I've been treating the Claude Academy enrollment list as append-only. Last week's export had records that are gone today. Bug?**

That's expected behavior, and the append-only assumption is wrong. An enrollment can leave the results of the List Academy Enrollments endpoint (`GET /v1/organizations/academy/enrollments`, available only to Claude Enterprise organizations) without notice. Two examples are a member leaving the organization and a member deleting their Claude Academy data. Those are examples, not necessarily the only causes.

The list covers only current members' enrollments that count toward the organization, so a departed member's progress isn't part of it. Write your comparison code so that an enrollment `id` seen in an earlier response can be absent from a later one without causing an error.